**The `content` array of a `search_result` as a place for supporting text**

Each Claude API `search_result` block has a `content` array of text blocks. That array is also where supporting text belongs when a custom tool returns search results, because a `tool_result` containing search results cannot hold a separate `text` block. A note added inside one of the results travels with it and becomes citable like the rest of its text. Here the second text block is the supporting note:

```json
{
  "type": "search_result",
  "source": "https://docs.company.com/pricing",
  "title": "Pricing Plans",
  "content": [
    { "type": "text", "text": "The Starter plan is $10 per user per month." },
    { "type": "text", "text": "Note: the Enterprise plan has custom pricing." }
  ],
  "citations": { "enabled": true }
}
```